Aiko works in the VS Code extension for Claude Code and wants her mod to show a small vector bar chart she already has as markup. The `Svg` element fits: it renders an SVG document in the Desktop app and the VS Code extension. The markup goes in `source`, next to `alt`, `width` and `height`:

```javascript
Svg({
  alt: 'Three bars of rising height',
  width: 120,
  height: 60,
  source:
    '<svg xmlns="http://www.w3.org/2000/svg" viewBox="0 0 120 60"><rect x="10" y="40" width="20" height="20" fill="#2e7d32"/><rect x="50" y="25" width="20" height="35" fill="#f9a825"/><rect x="90" y="5" width="20" height="55" fill="#c62828"/></svg>',
})
```

One warning applies before she shares the mod. For teammates who run Claude Code in the terminal, a pane whose only content is an `Svg` opens empty. She can check `e.surface` in her render handler and return different elements for them.